At a community garden nonprofit, one person runs the programs and also writes every letter and proposal. She has used Claude to find funders and draft a grant report, and she wonders whether it can help with the rest of her autumn list.

The fundraising skills in Claude for Nonprofits, used in Claude Cowork, cover five more tasks:

- checking fit for a grant (`/funder-and-grant-research`)
- writing a letter of inquiry or a proposal (`/grant-proposal-writing`)
- preparing for a funder call and following up (`/donor-and-funder-relations`)
- thanking donors (`/donor-and-funder-relations`)
- drafting a year-end appeal (`/donor-and-funder-relations`)

Each one starts the same way: she describes the task and shares her organization's documents. Claude prepares the first draft or research, and she reviews it before using it.